# `Send` with no messages resumes a stopped turn

On a message thread (beta) in the Anthropic Go SDK, an empty `Send` resumes a turn that stopped early. This requires the `resumption-2026-10-08` beta and `Resumption` enabled.

```go
resumed, err := thread.Send(ctx, anthropic.BetaMessageThreadSendParams{})
```

Tool runners are continued differently. If a runner from `thread.NewToolRunner` stopped at such a turn, create a new runner to carry on from there.